**Reference: tool names in the Adobe for Claude plugin**

Adobe for Claude is Adobe's plugin in the Claude marketplace, with the tagline "Design, combine, and edit with Adobe pro tools". It brings capabilities across Acrobat, Photoshop, Lightroom, Illustrator, Firefly, Premiere, Adobe Express, InDesign, and Stock directly into a Claude conversation. Its marketplace listing names the plugin's tools. The names are arranged here by the words they contain.

**Names that begin with `asset_`**

- Files and uploads: `asset_add_file`, `asset_add_file_check_status`, `asset_initialize_file_upload`, `asset_finalize_file_upload`
- Copies and folders: `asset_copy_assets`, `asset_create_folders`
- Previews: `asset_inline_preview`, `asset_preview_file`
- Search: `asset_search`
- Links and URLs: `asset_share_link`, `asset_get_presigned_urls`
- Collaborators: `asset_invite_collaborators`, `asset_list_collaborators`
- Stock: `asset_license_and_download_stock`
- Storage: `asset_migrate_guest_storage`

**Names without the `asset_` prefix**

- Acrobat: `acrobat_proxy`, `acrobat_readonly_proxy`
- Boards: `boards_create_new_board`, `boards_add_items_to_board`, `create_firefly_board`
- Design and color: `animate_design`, `change_background_color`
- Conversion: `convert_pdf_to_indd`
- Initialization: `adobe_mandatory_init`

Several names come in pairs that are easy to confuse. The upload pair differs in one word, `initialize` or `finalize`. The two Acrobat tools differ only in the word `readonly`. The collaborator tools use `invite` and `list`. Among the three board tools, two start with `boards_`, while `create_firefly_board` starts with `create_` and carries the Firefly product name. The fifteen `asset_` names above outnumber the nine others.